Different failed checks look the same from inside a GitHub Actions run when Workload Identity Federation denies the exchange for a Claude API access token: each yields a `401` `authentication_error` carrying the fixed text `Authentication failed`. Diagnosis happens in the Claude Console instead. Open `platform.claude.com/keys/workload-identity?tab=history`, the authentication history page, and find the entry for the attempt. Most entries, though not all, state the deny reason.